Dana manages infrastructure for a regional logistics firm and has been asked to find new cloud software, weigh the options and arrange the purchase. She already does much of her planning in Claude and would like to avoid moving to a separate catalog for each step.

The AWS Marketplace plugin, listed in the Claude marketplace on claude.com, addresses this. Its tagline reads "Discover, evaluate, and buy solutions for the cloud." The listing says the plugin gives access to AWS Marketplace directly from Claude, covering three stages: discovering cloud solutions, evaluating them and procuring them. Those match the three parts of Dana's assignment. To set it up, she opens the plugin's page at claude.com/marketplace/plugins/aws-marketplace and selects the "Add to Claude" button, which opens in a new tab.